**Design note: controlling classifier spend in Claude Approvals**

Each classifier run that calls a model in Claude Approvals (public beta, Team and Enterprise plans) is billed to the organization's usage credits. Spend depends on how far one run can go and on how many runs start.

**Limit per run.** The `budget` key in a custom classifier's `def.yml` takes `time`, `cost`, or both:

```yaml
budget: { time: 300, cost: 5 }
```

`time` counts whole seconds, with a default of `600` and a maximum of `3600`. `cost` counts whole US dollars, and `10` is both its default and its maximum. A request above the maximum gets the maximum and a warning. Reaching either limit stops the run, and a condition reads `incomplete`. The `cost` limit is compared with estimated spend, so the bill can exceed it. Below $5, a run on a large pull request can stop before answering.

**Runs from inputs.** An input is a value that a rule sets for a run. If rules request different values and the input has no `merge`, each value is a separate billed run. Any `merge` setting produces one run: `left` or `right` picks the earlier or later word in `values`, `min` or `max` picks the smaller or larger number, and `list` passes every word requested.

**Runs from ordering.** Under the default, `run: sequential`, an override's classifiers normally wait for the overrides above it. Under `run: parallel`, all can start together, which can bill runs that no verdict needed.

**Runs from events.** Opening a pull request ready for review, marking it ready, reopening or retargeting it, pushing a change to the diff, and rerunning the check can each start a run. Merging a policy file change, such as ending observe mode, makes Approvals evaluate some open pull requests automatically, with a possible run on each.